`build-zoom-team-chat-app`, a skill in the partner-built Zoom plugin of Anthropic's `knowledge-work-plugins` repository, links to sample code hosted in Zoom's GitHub organization. One sample is `zoom/chatbot-nodejs-quickstart`, labelled Chatbot Quickstart and described as the official tutorial. Another is `zoom/zoom-chatbot-claude-sample`, labelled Claude Chatbot, which shows AI integration. These are two of the five sample repositories that the skill links for Zoom Team Chat developers.